**sec-default's first run on `tool.check`**

The `tool.check` hook of Claude Code's sec-default mod begins by running the chain as it is. The answer passes when no link that may hold a person's plugin rewrote the verdict handed up to it. A rewrite means a more permissive decision, or the same decision under another reason, rule or hook; tightening is no rewrite, so a plugin that only listens or only tightens adds no run. The hook reads this off `next.trace`, measuring a link that never called `next` against a deny. A `prepend` entry beneath it counts like a `user` one, because neighbouring plugins sharing a worker are listed as one batch under the first member's tier.